Provider credentialing documentation is what gets requested when a prior authorization submission carries a National Provider Identifier (NPI) that could not be verified. Instead of a denial, the case receives a PENDING recommendation while that documentation is sought. This handling comes from the "Provider NPI not verified" row of the Lenient Mode decision table, the default policy in `references/rubric.md` of the Prior Authorization Review Skill, a Claude Code skill for health insurance payers in Anthropic's anthropics/healthcare repository on GitHub.